**Activating or deleting an organization's external storage**

Activation of external storage has a dedicated endpoint, separate from the one that creates it: POST /v1/organizations/external_storage/{external_storage_id}/activate, which answers with a `BetaExternalStorage`. Deletion uses the DELETE verb on /v1/organizations/external_storage/{external_storage_id} and answers with a different type, `BetaDeletedExternalStorage`. Python developers using the Anthropic SDK reach the first through `activate` and the second through `delete`, both on the beta resource `client.beta.organization.external_storage`.

```python
# client: an Anthropic Python SDK client
activated = client.beta.organization.external_storage.activate(external_storage_id)  # BetaExternalStorage
deleted = client.beta.organization.external_storage.delete(external_storage_id)  # BetaDeletedExternalStorage
```